**Limiting `navigate` to two sites in TypeScript**

Suppose Claude should open only `example.com`, `iana.org`, their subdomains, and `about:blank`. The check needs a case-insensitive test for a leading scheme, an `https://` prefix where one is missing, backslashes rewritten as slashes because a browser reads them that way in a web URL, and a final demand for `http` or `https`. The example function `isAllowed`, meant to be called from a `urlPolicy` in the beta browser toolset and not production grade, does this. Its Python counterpart `is_allowed` parses with `urlsplit`.

```typescript
const ALLOWED_HOSTS = ["example.com", "iana.org"];
const SCHEME_PREFIX = /^[a-z][a-z0-9+.-]*:/i;

function isAllowed(url: string): boolean {
  if (url.toLowerCase() === "about:blank") {
    return true;
  }
  const withScheme = SCHEME_PREFIX.test(url) ? url : `https://${url}`;
  const parsed = URL.parse(withScheme.replaceAll("\\", "/"));
  const host = parsed?.hostname ?? "";
  const listed = ALLOWED_HOSTS.some((name) => host === name || host.endsWith(`.${name}`));
  return (parsed?.protocol === "http:" || parsed?.protocol === "https:") && listed;
}
```